# Three name limits behind Claude Code tool errors: 64, 128 and 200

Claude Code sends tool definitions and past tool calls to the Claude API, and the API restricts the names in three different places. The number in an error message tells you which place is involved.

**64 characters applies to parameter names.** A tool's `input_schema` is the JSON Schema for its parameters. Every top-level property name in it has to match `^[a-zA-Z0-9_.-]{1,64}$`, which allows 1 to 64 ASCII letters, digits, underscores, dots and hyphens. A violation that reaches the API produces `tools.N.custom.input_schema.properties: Property keys should match pattern '^[a-zA-Z0-9_.-]{1,64}$'`, and the maintainer of the MCP (Model Context Protocol) server corrects it by renaming the property.

**128 characters applies to a tool's full name.** For MCP tools, that is the combined name, such as `mcp__<server>__<tool>`. From v2.1.292, Claude Code withholds a tool with a longer name from the set that it sends to Claude, while the other tools on that server continue to work.

**200 characters applies to a tool call in the conversation history.** When a recorded call carries a longer name, the API answers `API Error: 400 ... tool_use.name: String should have at most 200 characters`. Claude Code avoids this by trimming the name to 200 characters at two moments: when the response arrives and when a saved conversation is loaded. The call then ends in a `No such tool available` tool error, and the conversation goes on.

Before v2.1.281, no trimming took place. The long name stayed in the history, and each request that re-sent the conversation was refused, `/compact` and `--resume` included. Running `claude update` and resuming the conversation repairs the name as the transcript loads.